**We sell a SaaS product built on Claude Platform on AWS. Once we have Enterprise Frontier Safeguards, can we extend it to the businesses that buy from us?**

Only with Anthropic's approval. Enterprise Frontier Safeguards (EFS), which is in beta, is for your organization's internal use only, unless Anthropic approves your company to offer EFS to your customers. Getting access for your own organization and being approved to offer it onward are therefore two different things; until you have that approval, keep EFS to internal use.

If you do offer EFS to customers, expect one more difference. Access Transparency, which records Anthropic personnel access to the data it covers, follows different rules in the organization that carries your customers' traffic.